**My client wants a monthly Bing Ads summary without the jargon. What would the recap skill from PaidSync.ai put in it?**

The `microsoft-results-recap` skill, included in the Microsoft Ads Skills by PaidSync.ai plugin, writes a recap of Microsoft Advertising (Bing Ads) results in plain words. It handles either a week or a month, so a monthly summary fits. The figures it reports are spend, clicks, conversions, cost per conversion and revenue. Those numbers are set against two reference points: the target and the period before. The plugin can work from your Microsoft Advertising reports or live through its bundled PaidSync connector.